**Q: docx-js: bullets, images, page breaks, line breaks. Anything to watch for?**

Each of the four has a rule in Anthropic's docx skill, which uses docx-js (the `docx` npm package) to create Word documents. Bullet lists should come from a `numbering` config with `LevelFormat.BULLET`; never insert a literal `•` character. Every `ImageRun` requires a `type:` value, such as `"png"` or `"jpg"`. A `PageBreak` must sit inside a `Paragraph`. And `\n` should never be used to start a new line: write separate `Paragraph` elements instead.